**I tested Claude Opus 5.5 handing off to Claude Fable 5.1 and the earlier reasoning carried over. So the reverse direction works too?**

No, that pair works one way only. Under preserved thinking, Claude Fable 5.1 can read thinking blocks written by Claude Opus 5.5, but Claude Opus 5.5 can't read blocks written by Claude Fable 5.1. Each Claude model reads only some other models' thinking blocks, and you can't infer which from capability either, because even a move to a more capable model can drop the reasoning. Check the exact from-model and to-model before you switch. In the direction that doesn't work, you won't see an error: the Claude API drops the unreadable blocks for that request, and Claude Opus 5.5 answers without them.